**Q: How do I send a prompt to my finetuned Claude model on Bedrock and get the text back out? What goes in the model ID?**

The model ID is your Provisioned Throughput ARN, since a finetuned model has to be hosted with Provisioned Throughput in Amazon Bedrock first. The August 2024 Claude Cookbook tutorial on finetuning Claude 3 Haiku calls `invoke_model` on the `boto3` `bedrock-runtime` client in Python:

```python
import json
import boto3

bedrock_runtime = boto3.client(service_name="bedrock-runtime")
provisioned_throughput_arn = "YOUR_PROVISIONED_THROUGHPUT_ARN"

body = json.dumps({
    "anthropic_version": "bedrock-2023-05-31",
    "max_tokens": 1000,
    "system": "JSON Mode: Enabled",
    "messages": [{
        "role": "user",
        "content": [{"type": "text", "text": "What is a large language model?"}],
    }],
})

response = bedrock_runtime.invoke_model(modelId=provisioned_throughput_arn, body=body)
print(json.loads(response["body"].read().decode("utf-8"))["content"][0]["text"])
```

To reach the reply, read `response["body"]`, decode it as UTF-8, parse the JSON, and take the `text` of the first item in `content`.